`.anthropic-memory-store` is a marker file found in every memory store directory of a self-hosted Claude Managed Agents sandbox (beta). It links the directory to the store it belongs to, so leave it where it is. When the marker has been removed or altered while the directory still contains files, the worker stops syncing that directory. It also leaves the directory behind instead of removing it when it finishes with the session.